A teacher running a lesson needs a plan to teach from and a place to record what happens. For recording, there is an observation template: it explains how to use it, lists the look-fors and the misconceptions to anticipate, leaves room for notes on what each student did, and carries the sort for exit-ticket responses. For teaching, there is a lesson plan that follows the subject file's section structure. Both documents face the teacher, and the output contract of Anthropic's `k12-lesson-plan-creation` skill puts them in every lesson package.